**Q: After submitting a Message Batch to the Claude API, how do I find out when it's finished, and where do the outputs turn up?**

Poll the retrieve endpoint for the batch:

```
GET /v1/messages/batches/{message_batch_id}
```

This Claude API endpoint retrieves a Message Batch, which is a batch of Message creation requests. It is idempotent, so it can be called repeatedly to check for completion. Getting the outputs takes a separate step: the response includes a `results_url` field, and you make a request to that URL to access the batch's results. The flow is therefore to poll with the batch's ID until it completes, read `results_url` from the response, and request it.